**Stopping a work item immediately**

Sometimes a work item, a unit of work in a Claude API self-hosted environment, needs to end right away with no graceful shutdown. The beta Stop Work endpoint supports this, but only when the caller asks for it, because the setting is off by default. A single optional boolean in the request body controls the behavior. That boolean is `force`: it starts out as `false`, and sending `true` produces the immediate stop.

```json
{ "force": true }
```